**A Claude plugin for work on Azure Cosmos DB**

Someone who wants help modeling data in Azure Cosmos DB, optimizing queries against it, tuning its performance, or following best practices for it can find a plugin aimed at those four subjects in Claude's plugin marketplace on claude.com. The marketplace entry presents the plugin as an expert assistant for that database, and its name is Azure Cosmos DB Assistant.